**Worked example: six JSON dictionaries in one Claude reply**

Alex Albert's Claude Cookbook recipe "Prompting Claude for 'JSON mode'" (March 3, 2024) covers prompting for reliable JSON without constrained sampling, and its hardest case asks for many objects at once: a dictionary of five athletes and their sports, plus one more dictionary per athlete.

The recipe's single-object parser in Python takes `json_start = response.index("{")` and `json_end = response.rfind("}")`, then calls `json.loads(response[json_start : json_end + 1])`. With six dictionaries, that slice spans all of them, so the brace search does not do the job.

Tags solve it. The prompt says "Put this dictionary in `<athlete_sports>` tags" for the first object and "Put each of these additional dictionaries in separate `<athlete_name>` tags" for the rest. On the legacy `claude-haiku-4-5`, the reply contained one block of the first kind and five of the second. A regex collects them from `message`, the reply text:

```python
import json
import re

def extract_between_tags(tag: str, string: str, strip: bool = False) -> list[str]:
    ext_list = re.findall(f"<{tag}>(.+?)</{tag}>", string, re.DOTALL)
    if strip:
        ext_list = [e.strip() for e in ext_list]
    return ext_list

athlete_sports_dict = json.loads(extract_between_tags("athlete_sports", message)[0])
athlete_name_dicts = [json.loads(d) for d in extract_between_tags("athlete_name", message)]
```

Tagging, like using a stop sequence to cut off trailing text, works with any Claude model. One detail does not carry over: the recipe's request ended with the assistant message "Here is the JSON requested:". That is prefill, which only Claude Haiku 4.5 accepts, so leave it out on current models to avoid a 400.